Marcus works on a platform team that has wrapped nearly every internal service as a tool for Claude. The catalog has grown into the thousands. His workaround is a hand-kept table that guesses which tools to offer from keywords in the user's message, and it misses whenever someone phrases a request differently.

The Claude Cookbook recipe "Tool search with embeddings", from November 2025, covers this scale. It shows how to grow a Claude application to thousands of tools by using semantic embeddings for dynamic tool discovery. Semantic embeddings are numeric representations of meaning, and dynamic discovery means that the relevant tools are found as they are needed. Marcus can find the recipe at platform.claude.com/cookbook under the Tools and RAG & Retrieval categories and use its approach in place of the keyword table.